**Q: If I remember correctly, Jane Street said Fable 5.1 did better than Opus 5 on its coding problems. Do I have that right?**

Yes. Craig Falls, Head of Quantitative Research at Jane Street, said in Anthropic's case study: "In internal benchmarks, Claude Fable 5.1 solves more of our coding problems than Fable 5 or Opus 5, and achieves state of the art on trading intuition." His comparison covers two other models, Fable 5 and Opus 5, and he adds a separate claim about trading intuition. Both claims come from the trading firm's internal benchmarks, and the coding comparison concerns Jane Street's own problems.